Reviewing what his team's AI agent has been doing with their email platform, an operations lead at a travel agency sees short action names and wants to know how to read them.

The tools of the Resend connector for Claude have hyphenated names that put a verb first and the object after it. Examples include:

```
add-contact-to-segment
cancel-email
compose-broadcast
compose-template
create-api-key
create-automation
create-broadcast
create-contact-import
create-domain-claim
create-webhook
duplicate-template
get-automation-runs
```

The verb tells him the action, and the noun tells him which part of Resend it touches. So `cancel-email` cancels an email, `duplicate-template` copies an email template, and `get-automation-runs` retrieves the runs of an automation. Pairs such as `create-broadcast` and `compose-broadcast` show that Resend has separate tools for creating a broadcast and composing it.